**If I give a custom role "Can view" on Analytics in Claude Enterprise, those people can only read dashboards, right?**

Not quite. Analytics is the exception among admin permission areas: it offers no "Can manage" level, and "Can view" is not read-only.

The area covers usage analytics, Claude Code analytics, feature adoption metrics, and surveys. Beyond looking at those, a member with "Can view" can take these actions:

- Where surveys are available, they can create, close, and delete surveys, and export responses that include each respondent's email.
- Where smart reports are turned on, they can create, share, and delete smart reports.

Decide who gets Analytics with those abilities in mind. As with every admin permission, it applies only to members whose role is set to "Custom."